Rosa runs a neighborhood bakery with four employees. She spends her evenings on two chores that have nothing to do with bread: keeping the finances in order and writing flyers for seasonal specials. A regular customer told her that AI could help with both, but her web searches turn up advice aimed at software engineers.

The place for Rosa to look is "Claude for small business", a collection on Claude Academy at https://academy.claude.com/collections/small-business. The collection gathers resources designed to help small businesses get the most out of AI. Managing finances and developing marketing materials, the two jobs that fill Rosa's evenings, are the kinds of work it names as everyday small business uses of AI. She can open the collection, begin with the resources under "Start here", and continue with the short tutorials on Claude.